**Before and after: rewriting an eval result for a Claude app**

A team has changed the prompt of a Claude-powered tool that flags duplicate bug reports and writes a short explanation. Its eval set includes duplicates (positive cases) and non-duplicates (negative cases). The first draft of the results read:

> Accuracy is up. 33% faster than baseline. The overall score blends quality, speed and cost. Explanations pass the brevity check.

Each sentence loses information.

**"Accuracy is up."** With positives and negatives in one set, accuracy alone is not the metric to propose. The rewrite reports the confusion-matrix metrics: precision, recall and specificity.

**"33% faster than baseline."** A reader cannot tell from the percentage whether a turn takes 2 s or 20 s, and the absolute value is what is felt in production. The rewrite opens with absolute numbers, in the style of "19.8 s/turn, $0.031/call, 480 output tokens", and gives the relative change only after them.

**"The overall score blends quality, speed and cost."** Latency, cost and token counts are side-channel metrics, measured alongside quality. They are captured for every case no matter how quality is graded, and the rewrite shows them as separate columns next to the quality score instead of mixing them into it.

**"Explanations pass the brevity check."** The owner's actual wish was "shorter is better, but not at the cost of completeness". That is a tradeoff, so the rewrite reports a continuous measure. If the team later wants a cutoff, it can apply one to the recorded values; a pass/fail grade would already have discarded the shape of the tradeoff.